**The three Secrets Manager secrets of the Claude apps gateway AWS Terraform module**

`gateway-postgres-url`, `gateway-jwt-secret` and `gateway-oidc-client-secret` are the fixed secret names in the Claude apps gateway AWS Terraform module (anthropics/claude-code). A secret deleted with the default 30-day recovery window keeps its name reserved, so a later `terraform apply` fails with a name conflict until the window elapses. With `deletion_protection = false`, the destroy deletes them immediately (`recovery_window_in_days = 0`). After destroying a deployment that still had `deletion_protection = true`, or an older copy of the module, clear the scheduled deletions before re-applying:

```bash
for s in gateway-postgres-url gateway-jwt-secret gateway-oidc-client-secret; do
  aws secretsmanager delete-secret --secret-id "$s" --force-delete-without-recovery
done
```